Recommended and default are not the same thing on Claude Opus 4.8 and Claude Opus 4.7. Coding and agentic work is advised to begin at `xhigh`, yet a Messages API request that names no level runs at `high`. Nothing raises the level automatically, so the request has to state the one it wants, which then replaces the default. The field that does this is `output_config.effort`:

```json
{"output_config": {"effort": "xhigh"}}
```